**Q: Claude Code spend isn't landing on our tagged project. No error. Where's the project picker?**

Claude Code doesn't have one, and it gives no warning when usage goes untagged. For project tags (beta, Claude Enterprise plans), set the project in a settings file. Copy the ID after `/project/` in the project's URL, stopping at any question mark, and add:

```json
{ "attributionProject": "PROJECT_ID" }
```

Use `.claude/settings.json` in a repository, where it takes effect after you trust the folder when Claude Code asks, or `~/.claude/settings.json` to apply it across repositories. This works in the terminal or on desktop with Claude Code 2.1.305 or later, or Claude Desktop 3.6556.1 or later.

Keep the file valid JSON, because a stray comma can break Claude Code on that computer.